A developer maintains a tool that pulls relevant cells from large spreadsheets before handing them to a language model. He wants to know which model features helped a comparable product.

Crunched, an AI Excel analyst, had built a context searching system that gathers the right information for each task. Anthropic's case study says Claude Sonnet 4.5 extended that system in three ways. Parallel tool calling let Crunched gather context from multiple workbook locations simultaneously. The extended context window let the system process more information at once, which reduced the risk of missing critical dependencies. Low latency enabled the real-time iteration speed that power users demand. Co-founder Michael Sakowski said, "Sonnet 4.5 is the best booster of our context searching system—it increased its range by a lot."